**Reading the title of a Claude migration guide**

Every model name in the Claude Platform migration guides has two parts after the word "Claude": a family, such as Haiku or Opus, and a version number. A guide's title names the destination of the migration, that is, the model an application will run on after leaving a previous Claude version.

The families do not all stand at the same version. Claude Haiku is at 5.5 in these guides. Claude Opus and Claude Sonnet are both at 5.6, while Claude Fable and Claude Mythos are both at 5.2. A developer therefore cannot assume one common number across the latest models.

What a version number tells the reader depends on which number it is:

- **5.5** points to one model and one document. A move to Claude Haiku 5.5 from an earlier Claude version is described in the "Claude Haiku 5.5 migration guide".
- **5.2** points to two models but still to one document. Whether the destination is Claude Mythos 5.2 or Claude Fable 5.2, the text to read is the "Claude Fable 5.2 and Claude Mythos 5.2 migration guide".
- **5.6** points to two models and two documents. Claude Sonnet 5.6 is covered by the "Claude Sonnet 5.6 migration guide", and Claude Opus 5.6 by the "Claude Opus 5.6 migration guide".

Of the three numbers, then, only 5.6 fails to identify a guide by itself; there the family name decides which document applies.